**Q: My understanding is that the merchant agent in anthropics/commerce-agents should pull the overall snapshot before drilling into a single metric. Is that the right order?**

Yes. The `performance-insights` skill tells the merchant agent to start with `get_business_snapshot` for the period asked about. That call gives the headline figures, the prior period (`compare_to` and the change percentages), and the alert counts that every later figure is read against. The second step is `query_metrics`, which the skill uses for one metric over time. When the question is about part of the operation rather than the whole, the skill says to narrow that query to a segment.